**I figured `localhost` and `127.0.0.1` were interchangeable, so I registered `http://localhost/callback` for Claude Desktop's bootstrap sign-in. Is that fine?**

Not with the default settings. When Claude Desktop signs in to a bootstrap server through a separate identity provider with PKCE, it sends `http://127.0.0.1:<port>/callback` as the redirect URI by default. Register the URI with `127.0.0.1` so that it lines up with what the app sends.

There is a setting for identity providers that accept nothing but `localhost` in a registered redirect URI. In `bootstrapOidc`, the key you deploy alongside `bootstrapUrl` for this mode, set the `redirectHost` field to `localhost`. Then register `http://localhost/callback`. If you have also set a redirect port, include it and register `http://localhost:<port>/callback`.